Which region wins when three are set? A developer of a sheet-music annotation app faces that question. Her code passes one AWS region to the client, the container exports a different one, and her AWS profile names a third. The app calls Claude through Amazon Bedrock with the `anthropic` Python SDK 1.x.

`AnthropicBedrock` and `AsyncAnthropicBedrock` on 1.x look for a region in a fixed order:

1. The `aws_region=` argument.
2. The `AWS_REGION` / `AWS_DEFAULT_REGION` environment variables.
3. The region configured for the boto3 session or `aws_profile`.

Her constructor argument therefore takes priority. If she deletes it, the environment variable applies, and the profile's region counts only when neither of the first two is present. The profile is honoured for region lookup as of 1.x. With no region from any of the three, construction raises `ValueError`.